**Field reference: the `cost` object in Claude cost analytics rows**

Every row from `GET /v1/organizations/analytics/cost`, part of Claude Platform's beta Usage and Cost Analytics API, keeps its metrics in a `cost` object with four fields.

```json
"cost": {
  "currency": "USD",
  "amount": "41280.000000",
  "list_amount": "51600.000000",
  "requests": null
}
```

**`amount`** is the cost with discounts applied and credits not yet applied. It is a string, not a number, and it counts cents to six decimal places. The value above is $412.80.

**`list_amount`** prices the same usage at list prices, in the same string format. Here it is $516.00, which is $103.20 more than `amount`.

**`currency`** never varies. It is always `"USD"`.

**`requests`** is the request metric for the row. It turns `null` on every row as soon as the query groups by `cost_type` (one row per kind of cost) or `token_type` (one row per kind of token), as happened in this sample. To get request figures from this endpoint, leave both dimensions out of `group_by[]`.

**What the two amounts leave out.** Requests served under a Priority Tier commitment add zero token cost to both `amount` and `list_amount`, because the commitment covers them. Switching to `list_amount` therefore doesn't reveal a price for those tokens. The commitment fee is billed separately and appears nowhere in this data. Web search performed on such requests is the exception: it is billed at the standard rate. The requests themselves remain visible on `GET /v1/organizations/analytics/usage`, marked `service_tier: "priority"`.

Direct HTTP callers send `anthropic-beta: analytics-usage-cost-2026-08-24` and an `anthropic-version` header on each request. The SDK and the `ant` CLI add both.